**Checking a connector listing before building Claude sign-up**

Suppose a developer's connector listing is unpublished, has more than one server address, or is a Community listing. In each case it falls short of what the beta of signing in with Claude needs for the **Continue with Claude** option on a connector. The listing that qualifies is published, points to a single server address, and is of the type called a Verified listing.